Workspace keys, along with any other key scoped to a single workspace, do not work with Claude Platform's legacy Usage and Cost API. Three kinds of credential are accepted: a Console Admin API key, an access token with the `org:admin` scope, and a personal or service account key scoped to the organization. A personal key has the permissions of its user, and a service account key has the permissions of its service account.